The Zoom plugin's guide "Retrieve Meeting Details and Subscribe to Events" lists five patterns: server-side webhooks over HTTP, server-side WebSockets, client-side SDK events, real-time media events, and polling the Reports API. The `zoom-rest-api` skill appears in all five. In the first four it is chained into a second skill of this partner-built Claude plugin (`webhooks`, `zoom-websockets`, `zoom-meeting-sdk` and `rtms` respectively), while the Reports API pattern uses it alone.